**Claude asked for three tools in one reply and one of them failed. I figured I'd send back the two good results and drop the third. That's fine, right?**

No, send three results. Every `tool_use` block, which is Claude's request to run a tool, needs a matching `tool_result` block, and a failed call is no exception. The Rust client in the Model Context Protocol (MCP) "Build an MCP client" tutorial (docs version 2026-07-28) handles this by looping over all the `tool_use` blocks in the reply, calling each tool through the MCP session with `session.call_tool(params)`, and building exactly one `tool_result` per request. Each result carries the request's `id` in its `tool_use_id` field. For your failed call, the client would still build a result, with the error message as `content` and `is_error` set to `true`.